**Which value to send for the next or previous page**

Fetching the next page of organization members requires the ID of the final user on the current page, and going back requires the ID of the opening one. The Claude API's beta List Users endpoint (`GET /v1/organizations/users`) reports both, so the client does not have to extract them from `data`. Going forward, the `after_id` query parameter takes the response's `last_id`; going backward, `before_id` takes its `first_id`. Both fields are a string or null.